**Checking which parts of a support system are affected**

Grace leads the team behind a furniture retailer's customer support system. One part asks Claude for ticket summaries in a fixed data format. Another part lets Claude call an order-lookup function with arguments held to a defined shape. After hearing that a guarantee is going away on newer models, she hopes that only the summaries need rework.

Both parts need it. Claude Opus 5.6 and Claude Sonnet 5.6 use Structured Outputs v2, under which the API no longer guarantees that a response matches the developer's schema. Anthropic's changelog entry of Dec 21, 2026 says: "This applies to JSON outputs and strict tool use." Grace's summaries are JSON outputs, and her schema-bound function calls are strict tool use. She should put both code paths on the list of updates to finish before her team switches to either model.